Ravi's bicycle shop is releasing a new commuter model, and he wants a brand-new ad push on Facebook, Instagram and TikTok. He has a budget and an audience in mind and wants to confirm what was actually built before anything runs.

The `adspirer-social-campaign-launch` skill in the Adspirer Social Ads plugin for Claude is the one for new builds. It plans and creates Meta and TikTok campaigns through Adspirer, and is used for new paid-social campaign builds with approved budgets, targeting, creative, paused creation and readback.

In practice, Ravi approves the budget, the build includes targeting and creative, the campaign is created paused, and readback reports back what was created. The plugin can build image, video, carousel and Advantage+ catalog campaigns on Meta and video campaigns on TikTok.